Rafael maintains a large web app and has been prefixing conversation titles with "billing-" or "search-" to keep related work together. The Claude Code VS Code extension has groups for this purpose, managed in the sessions list that opens from the Claude icon in the Activity Bar.

He right-clicks a session and uses the menu to add it to a new or existing group, or to take it out of one. The menu's labels depend on the **New Look** setting. To move all his billing sessions at once, he `Cmd`-clicks each one on Mac (`Ctrl`-click on Windows/Linux) and then right-clicks the selection.

Groups themselves are renamed or deleted by right-clicking the group's header. When Rafael finishes the search project and deletes that group, its sessions return to the ungrouped list.